**Q: I've been using Claude Code for a few weeks and finally want to try writing a skill (one of those packaged procedures). There are about ten things I could automate. Where would you start?**

Start with a verification skill, meaning a skill that checks Claude's own work. Without one, the checking hangs on your memory. Claude finishes a refactor, and you have to remember to ask it to run the tests, or to read the diff yourself. Forget that a single time and bad code slips through. A verification skill takes your memory out of the process: once a finished change matches the skill's description, the checks run without you asking. That is why it's the one to build first in Claude Code.